Jun is new to infrastructure work and has been asked to write the shortest valid definition of a company-wide Anthropic notification endpoint. He wants to know which fields he can't leave out.

In the Anthropic Terraform provider, `anthropic_beta_organization_webhook` requires exactly two arguments. `enabled_events` is a Set of String naming the event types to deliver, and an empty set isn't allowed: it has to contain at least one type. `url` is a String marked Sensitive, holding the HTTPS address that receives the deliveries. The remaining arguments, such as `name`, `description` and `betas`, are optional. Jun's minimal block looks like this:

```terraform
resource "anthropic_beta_organization_webhook" "minimal" {
  enabled_events = ["user_profile.enforcement_action_resolved"]
  url            = "https://example.com/anthropic-webhooks"
}
```